# Which request to send: removing a telemetry destination workspace on three platforms

The Remove a Telemetry Destination Workspace operation deletes one workspace from the workspace list of a telemetry destination, a target that receives workspaces' spans. The path ending is identical everywhere, but the host and the credentials depend on where the organization uses Claude. In all three commands, `$DESTINATION_ID` is a `tdst_...` ID and `$WORKSPACE_ID` is the `wrkspc_...` ID to remove. Each one also sends the optional `anthropic-version` header with the value `2026-10-21`.

**Choose the Claude API form when calling Anthropic directly.** The host is `api.anthropic.com`, and the bearer token is an Anthropic API key.

```bash
curl https://api.anthropic.com/v1/organizations/telemetry_destinations/$DESTINATION_ID/workspaces/$WORKSPACE_ID \
    -X DELETE \
    -H 'anthropic-version: 2026-10-21' \
    -H "Authorization: Bearer $ANTHROPIC_API_KEY"
```

**Choose the AWS form on Claude Platform on AWS.** The host includes the AWS region, and the request is signed with SigV4 using AWS credentials. It also sends a session token and an `anthropic-workspace-id` header.

```bash
curl https://aws-external-anthropic.$AWS_REGION.api.aws/v1/organizations/telemetry_destinations/$DESTINATION_ID/workspaces/$WORKSPACE_ID \
    -X DELETE \
    -H 'anthropic-version: 2026-10-21' \
    --aws-sigv4 "aws:amz:$AWS_REGION:aws-external-anthropic" \
    --user "$AWS_ACCESS_KEY_ID:$AWS_SECRET_ACCESS_KEY" \
    -H "x-amz-security-token: $AWS_SESSION_TOKEN" \
    -H "anthropic-workspace-id: $ANTHROPIC_AWS_WORKSPACE_ID"
```

**Choose the Google form on Google Cloud (Anthropic managed).** The host is `claude.googleapis.com`, and the organization path sits after a prefix that names the Google Cloud project and ends in `claudeOrganization/invoke`. The bearer token comes from `gcloud`.

```bash
curl https://claude.googleapis.com/v1/projects/$ANTHROPIC_GOOGLE_CLOUD_PROJECT/locations/global/claudeOrganization/invoke/v1/organizations/telemetry_destinations/$DESTINATION_ID/workspaces/$WORKSPACE_ID \
    -X DELETE \
    -H 'anthropic-version: 2026-10-21' \
    -H "Authorization: Bearer $(gcloud auth application-default print-access-token)"
```

Only the AWS request uses signing options. The other two authenticate through an `Authorization: Bearer` header and differ in where the token comes from.